A resource control policy (RCP) in your AWS organization can block customer-owned storage for Enterprise Frontier Safeguards (beta). This happens when the RCP denies AWS STS actions to principals outside the organization, and only in that case do you need an exception for Anthropic's AWS account. Without the exception, AWS refuses Anthropic's requests to assume the IAM roles for your Amazon S3 bucket, whatever their trust policies say. In the Claude Console, **Test setup** then fails at the IAM roles.